**Speed-to-lead and out-of-scope inquiries**

Anthropic's Small Business plugin includes the speed-to-lead skill, which tells Claude not to ignore inquiries for work the business doesn't do. Such an inquiry should get a short, honest reply, which can point the prospect to another provider. The skill's gotchas file reasons that silence reads as being ignored, and that in a small market it produces the review saying "nobody ever got back to me." The file also states that owners consistently report referral flow coming back from these replies.